**Questions and answers on the Wix connector for Claude**

*What business tasks does the connector handle?*
Its Claude marketplace listing names five kinds of work: selling products and taking payments, scheduling appointments, managing events, keeping track of customers, and updating content and forms. The listing says the user does these things simply by asking in chat.

*What size of project is it meant for, and how long does setup take?*
The listing claims a range that runs from a landing page up to a full online business, and it says that Wix gets users online "in minutes". Both statements are claims made by the Wix listing.

*How many tools does it have?*
There are 12. In the published order they are `WixREADME`, `SearchWixWDSDocumentation`, `SearchWixRESTDocumentation`, `SearchWixSDKDocumentation`, `SearchBuildAppsDocumentation`, `SearchWixHeadlessDocumentation`, `ReadFullDocsArticle`, `ReadFullDocsMethodSchema`, `CallWixSiteAPI`, `ListWixSites`, `ManageWixSite` and `SupportAndFeedback`.

*How many of those concern documentation?*
Seven do. Five are search tools, and they occupy the second through sixth places in the list, from `SearchWixWDSDocumentation` to `SearchWixHeadlessDocumentation`. The two full-docs reading tools follow directly after them, with `ReadFullDocsArticle` in seventh place and `ReadFullDocsMethodSchema` in eighth.

*Is there a separately named tool for each business task?*
No tool name among the 12 mentions payments, appointments, events, customers or forms. Those tasks appear in the listing's description of the Wix connector.